A language-flashcard app has hundreds of test files. Its developer lets an agent trigger test runs, and has been explaining in a long paragraph of instructions that the agent must always say which file it means.

For a custom tool in Claude Managed Agents, that requirement goes in the tool's `input_schema`, where its arguments are declared. `properties` names each argument with a type and a description, and `required` lists the mandatory ones. A `run_tests` tool with one mandatory string, `test_path`, is written this way in the `tools` array passed to `client.beta.agents.create` in TypeScript:

```typescript
{
  type: "custom",
  name: "run_tests",
  description: "Run the test suite",
  input_schema: {
    type: "object",
    properties: {
      test_path: { type: "string", description: "Path to test file" },
    },
    required: ["test_path"],
  },
  permission_policy: { type: "auto" },
}
```

When the agent calls the tool, the session's stream carries an `agent.custom_tool_use` event with the arguments in `event.input`.